Whether founders and employees assigned their IP, whether open source in the product brings copyleft risk, which key IP is licensed rather than owned, and whether IP litigation is pending or threatened are the questions asked of IP documents in a deal. Corporate documents are examined for an accurate cap table, outstanding options and warrants, board consents the transaction needs, drags, tags and ROFR restrictions in stockholder agreements, and subsidiary and intercompany arrangements. Both lists are standard extraction sets in diligence-issue-extraction, from the corporate-legal plugin in Anthropic's claude-for-legal repository.